While writing her own Model Context Protocol (MCP) client, Nkechi added a header to tool calls so a gateway could tell what kind of message it was. She left it off notifications, assuming those messages did not need labelling.

Under SEP-2243, the MCP proposal created 2026-02-04 for the Streamable HTTP transport, her assumption is wrong. Every POST must include an `Mcp-Method` header whose value mirrors the `method` field of the JSON-RPC body, and this holds for all requests and all notifications. A notification looks like this:

```http
POST /mcp HTTP/1.1
Content-Type: application/json
Mcp-Session-Id: 1f3a4b5c-6d7e-8f9a-0b1c-2d3e4f5a6b7c
Mcp-Method: notifications/initialized

{
  "jsonrpc": "2.0",
  "method": "notifications/initialized"
}
```

The header is required for compliance with the MCP version that introduces it. SEP-2243 is a Final historical record, so Nkechi should check the current specification too.